**Which settings make Claude ask before a shell command reads outside my project folder?**

*In a Code session in Claude Desktop, Claude tried to run a shell command that looks at a file outside the folder we were working in, and I got an approval request. What triggers that?*

A pair of settings can cause it. The first is `blockReadsOutsideWorkingDirectories`, which restricts reads outside the session's working directories, and it has to be on. The second is Claude Code's `sandbox.autoAllowBashIfSandboxed`, which lets most sandboxed commands run unprompted, and it has to be off. Off is its default.

While both conditions hold, a sandboxed command that reads outside the working directories can ask for your approval before it runs. Changing the permission mode may not remove the request, because it can appear even in bypass permissions mode.